`auto_paging_each` is the Ruby SDK iterator that walks across the pages of results from `client.beta.agents.versions.list(agent.id)`. Together, the two calls read the full version history of a Claude Managed Agents agent, which gains a version each time an update changes it. The block receives one version at a time, and `version.version` and `version.updated_at` supply its number and update time.

```ruby
client.beta.agents.versions.list(agent.id).auto_paging_each do |version|
  puts "Version #{version.version}: #{version.updated_at.iso8601}"
end
```